**Are Claude Tag match fields combined with AND or OR?**

*If I set hosts and methods on a domain rule, does a request have to fit both, or either one?*

Both. A domain entry in the Claude Tag API (beta, Claude Enterprise organizations only) matches when the request fits at least one item in every list, so it is OR within a list and AND across lists. The lists you can send in `match` are `hosts`, `ports` (numbers from 1 to 65,535), `methods` and `path_patterns`. `hosts` is required for allow entries and block entries alike.

```json
{
  "match": {
    "hosts": ["example.com", "*.example.com"],
    "methods": ["GET", "POST"]
  },
  "action": {"type": "allow"}
}
```

A `POST` to `example.com` on port 443 matches this entry. A `DELETE` to that host doesn't.